A product manager at an education startup keeps asking how far along the overnight essay-feedback run is and how many items failed. The developer, Jonas, has been estimating progress from elapsed time.

The Claude API's List Message Batches endpoint (`GET /v1/messages/batches`) reports real numbers. In its example response, each batch has a `request_counts` object that breaks the batch's requests into five groups:

```json
"request_counts": {
  "canceled": 10,
  "errored": 30,
  "expired": 10,
  "processing": 100,
  "succeeded": 50
}
```

In this example, 100 requests are `processing`, 50 have `succeeded`, 30 have `errored`, 10 were `canceled` and 10 have `expired`. Jonas can put these five values on a dashboard for each batch in the response's `data` array, so the manager sees progress and failures without asking.